**First week with the Anthropic Python SDK. What does the second call look like when a search turn pauses?**

It repeats the first call, with Claude's paused content appended as an assistant message. This Messages API example uses `claude-opus-5-6` and web search, doesn't enable the Resumable Messages beta, and sends no container ID:

```python
tools = [{"type": "web_search_20250305", "name": "web_search"}]
user_message = {"role": "user", "content": "Search for latest AI news"}

response = client.messages.create(
    model="claude-opus-5-6",
    max_tokens=4096,
    tools=tools,
    messages=[user_message],
)

if response.stop_reason == "pause_turn":
    continuation = client.messages.create(
        model="claude-opus-5-6",
        max_tokens=4096,
        tools=tools,
        messages=[
            user_message,
            {"role": "assistant", "content": response.content},
        ],
    )
```

Pass `response.content` untouched, reuse the same `tools`, and add no user message at the end. A response that includes a `container` also needs its ID sent back.